A workshop volunteer is browsing the anthropics/cwc-workshops repository on GitHub before an event and finds a small folder about digging in a block game. She wants to know what it is for before she explains it to attendees.

The file is agent-battle/skills/mining/SKILL.md, the `mining` skill from Agent Battle. Agent Battle is a 45-minute workshop demo from Anthropic about Claude Managed Agents: participants configure an agent, and that agent drives a Minecraft bot whose goal is to mine diamonds. The skill's frontmatter states its purpose in one line:

```yaml
---
name: mining
description: Where diamonds spawn in Minecraft 1.20.
---
```

So she can tell attendees that this skill concerns where to find diamonds, and that it is written with Minecraft 1.20 in mind.